`/corporate-legal:entity-compliance` is the Entity Management module's command in Anthropic's Corporate Counsel Plugin. It maintains a compliance calendar tracker in YAML and supports five operations: init, report, update, audit and export. The tracker covers filing deadlines by entity and by state, offers a health audit, ingests CT Corp reports and exports to CSV.

```
/corporate-legal:entity-compliance
```